**What does the `checkly` skill actually do?**

Inside the Checkly plugin from the Claude marketplace, the skill called `checkly` is the one devoted to monitoring checks. According to its listing, it is used to set up, create, test and manage those checks, and it does so using the Checkly CLI, which is the command-line interface for Checkly. An AI coding agent would turn to it for any of those four jobs, from initial setup through to ongoing management. It shares its name with the plugin, but it is one of two skills there, alongside `playwright-best-practices-for-agents`.